"Do we have to register the new model somewhere first?" asked a developer on a museum's exhibit-guide project. Her team hosts its own agent server, installed before the Claude model she wants existed, and its calls go straight to the Claude API.

Usually she doesn't. Her self-hosted Claude Managed Agents server has `inference.provider` at its default, `anthropic`. Under that value, and under `bedrock` for Amazon Bedrock, the server finds a model newer than its own release in the provider's model list. She names the model in the agent by its Claude API ID and saves the agent.

The exception shows up at save time. If the server hasn't found the model, saving fails with `model is not supported`, which means there is something to fix, such as a model list the server can't read. The `vertex`, `foundry` and `gateway` providers do require a settings change.